**Need a copy-paste `match` for one Google service account calling the Claude API via WIF.**

Here is the `match` block of an Anthropic federation rule, the Workload Identity Federation (WIF) resource that selects which Google-signed identity tokens are accepted:

```json
"match": {
  "audience": "https://api.anthropic.com",
  "claims": {
    "sub": "104892101234567890123",
    "email": "inference-worker@my-project.iam.gserviceaccount.com"
  }
}
```

Swap in your own service account's numeric unique ID for `sub` and its address for `email`. Keep `audience` identical to what your workload requests from the Google Cloud metadata server. The block contains no `subject_prefix` on purpose: Google's `sub` has no stable prefix, so it gets an exact match. Your workload should request its token with `format=full` so that the `email` claim is present.